**Fetch finds my card from the server URL, so Check should accept the same URL, right?**

It won't behave the same way. In the MCP Inspector web client's **Import from Server Card…** dialog (2.21.0 or later), **Fetch** is a split button, and its arrow switches it to **Check**. **Check** runs the hosting checks, which examine how a Server Card (the JSON description of a remote MCP server) is hosted, and it neither imports nor connects.

It takes a card URL, a catalog URL or a domain. Unlike **Fetch**, it tests a URL exactly as given and never tries `<url>/server-card`, so enter the card's own URL rather than the MCP server's. The button becomes enabled once the field holds a target that the selected action accepts.